House style at an e-sports tournament organizer is to configure every service through environment variables. A developer adding alert emails for the bracket-scheduling agents starts listing the mail server, sender and recipients in `.env`.

Such variables exist for a self-hosted Claude Managed Agents server: `mail.host` maps to `CMA_MAIL__HOST`, `mail.recipients` to `CMA_MAIL__RECIPIENTS` and `console.url` to `CMA_CONSOLE__URL`, each with two underscores after the section name. Docker Compose and Kubernetes deployments follow a different rule, however. There, all email settings other than the password go in the settings file:

```yaml
mail:
  host: smtp.example.com
  from: cma-server@example.com
  recipients:
    - alerts@example.com
  username: mailer
console:
  url: https://cma.example.com
```

Only `CMA_MAIL__PASSWORD` stays in his `.env`. On Kubernetes, the same settings sit under `config` in the existing `server` block, and the password goes in a Secret.